A memo produced with the `fto-triage` skill (ip-legal plugin, Anthropic's claude-for-legal repository) opens with a disclaimer. It says a formal freedom-to-operate (FTO) opinion requires a comprehensive search, full claim construction and element-by-element infringement analysis by registered patent counsel. It warns that patent infringement is strict liability and that willful infringement triples damages. It also states that a "no obvious blocking patents" result does not mean the product is clear. The next line gives the rating:

```markdown
**Triage result:** [GREEN / YELLOW / RED — one sentence why]
```